**A 200 response means Claude read all the earlier reasoning I sent back, doesn't it?**

A successful response doesn't prove that. With preserved thinking, on models such as Claude Opus 5.5, the Claude API can drop thinking blocks and still answer. That happens after a switch to a model that can't read the blocks, for account-tied blocks sent from an account other than the producing one or a linked one, and when `prefix_mismatch_behavior` is set so that blocks failing the prefix check are dropped. The place to look is the `input_transformations` field of the response. It lists the thinking blocks that the API dropped or let through, so it shows what happened to the reasoning you returned.